A farm-equipment dealer has finished building a warranty-lookup helper and wants its service-desk lead agent to begin handing work to it tomorrow morning. The developer searches the session-creation call for somewhere to add the newcomer and finds nothing suitable.

With Claude Managed Agents (beta), the set of agents that a coordinator can delegate to, its roster, is part of the coordinator agent itself. Changing it takes two steps, in this order:

1. Update the coordinator agent's top-level `multiagent` field so that the roster includes the warranty helper.
2. Start a session that references that coordinator.

The roster does not go on `sessions.create()` or in `tools[]`. One check before step 1: the warranty helper must not have `multiagent` set on its own config, because rostering such an agent makes the update fail validation.